**Upgrading, assigning and deleting Zoom Phone Appliance devices**

A firmware or app upgrade for a Zoom Phone Appliance (ZPA) is requested with `POST /devices/zpa/upgrade`, and version info is read from `GET /devices/zpa/zdm_groups/{zdmGroupId}/versions`. Deleting a ZPA device by its vendor and MAC address uses `DELETE /devices/zpa/vendors/{vendor}/mac_addresses/{macAddress}`. `POST /devices/zpa/assignment` assigns a device to a user or common area, while `GET /devices/zpa/settings` gets settings by user ID. These five calls are the ZPA endpoints of the Zoom Meetings API, recorded under Devices in the Meetings reference of the partner-built Zoom plugin in Anthropic's anthropics/knowledge-work-plugins repository.